A systems administrator at a logistics company pushes Claude Desktop settings to hundreds of laptops through MDM (mobile device management). She wants to manage them from Anthropic's console instead, but she doesn't want to change the cloud service that answers the app's model requests.

The Enterprise Admin Console supports this move. A Claude Desktop fleet can come from MDM, from a bootstrap server, or from in-app configuration, and it can keep its inference provider. There is one exception: a fleet whose provider is the Claude API can't keep that provider.

Two things come before any migration step. She requests an organization, and she connects her company's identity provider. After that, she runs through the migration steps on a single test device before touching the rest of the laptops.